# Worked example: updating a plugin with skill scanning on

Priya runs Claude Desktop on third-party (3P), version 20.24353.0, and tests skill scanning, the feature that checks user-added skills and uploaded plugins for malicious content.

**Step 1: enable it.** In the in-app configuration window she turns on **Skill and plugin security scanning** under **Capabilities**, clicks **Apply Changes**, and relaunches, because a change made in this window waits for a relaunch. A version before 20.10192.0 would have labeled the switch **Scan user-created skills**.

**Step 2: upload a new version.** She uploads an update to a plugin that she already uses. The upload starts a scan, just as creating or editing a skill or plugin, or having Claude save one, would. She can't use the update until the scan finishes, and the app would block it on a failure.

**Step 3: keep working.** Her previous version stays in use until the update passes. On her version the same holds for skills. Before 20.12914.0 it held for plugins alone, and saving a new skill retired the old one immediately.

**Step 4: a large plugin.** The plugin has 600 KB of text. Over 400 KB in total, or for a skill a single text file over 100 KB, the scan goes to one of the models that allow larger skills. Had her model list lacked one, the usual model would scan the plugin in parts, as it does from 20.12914.0.

**Step 5: the result.** The scan ends in **Caution**, so she can use the plugin. That label means an unconfirmed concern or, from 20.3155.0, certain files that the scan can't open, such as programs.